Item 4 of the worklist was the first change made in the support-desk "as-tool" example run of anthropics/single-agent-loop-kit, because the person directing Claude Code picked it. They asked for that single change, calling `diagnostics` as a tool, instead of the returns fold. The comparison point for it was the `baseline` variant (commit 0610370), and the work itself went onto a branch named `as-tool-diagnostics`, at commit 52251d4.